**The `agent` object in an Archive Session response**

`agent` is the part of a Managed Agents session that holds the agent's configuration. In the example response of the Claude API's beta Archive Session endpoint, it has `id` (prefixed `agent_`), `name`, `description`, `execution_identity`, `mcp_servers`, `model`, `multiagent`, `skills`, `system`, `tools`, `type` and `version`. The nested `model` object has four keys:

```json
"model": {
  "id": "claude-opus-5-5",
  "effort": { "type": "low" },
  "inference_geo": "inference_geo",
  "speed": "standard"
}
```